Keep-alive timing for Claude's 5-minute prompt cache is measured from when the previous request started, not when it ended, because the cache lifetime runs from the start. Send the first keep-alive request (a replay that refreshes the cache) within 4 minutes of that start, then repeat every 4 minutes until the next turn arrives or the session ends. A late one saves nothing: after expiry, the next request of any kind, keep-alive included, re-writes the prefix at the cache write price.